**I assumed every tool result has to land in Claude's context window. My search agent makes lots of calls and uses a fraction of the output. Is that unavoidable?**

No. Programmatic tool calling on the Claude Platform addresses this case. Claude runs several tool calls from code, the code filters what comes back, and the filtered result is all that enters the context. The raw output that your agent would have ignored stays out.

The feature's documentation reports 24% fewer input tokens on agentic search benchmarks, and the score on those benchmarks was higher too. That figure comes from search benchmarks, so check the net effect on your own agent before you count on a similar saving.